**My self-hosted managed-agents worker in Go runs tool calls serially. I thought the Anthropic SDK always parallelized them?**

Parallel execution is how the Messages tool runner treats multiple calls in one message. In the Go SDK's self-hosted managed-agents helpers, calls run one at a time by default.

To change that, pass a higher `MaxConcurrentCalls`, or a negative value for no limit. The calls of different session threads then run concurrently, and your tools must be safe to call concurrently.

Plan for cancellation as well. An interrupt or the 325 s limit can cancel a call, so each tool should honor the `ctx` (`context.Context`) that its handler receives.